**Can I count on each unit of work in a workflow run being handled exactly once? One of my tools appends a row to a table.**

No. In Claude Managed Agents (beta), a workflow run (the execution of a program that an agent wrote to run many agents) can create more than one thread for the same piece of work. Each thread is an agent that can call your tools, so the same call might reach you twice.

Make the tools that your agents call safe to call twice. A plain append would leave a duplicate row. Change the tool so that a repeat does no harm, for example by having it check whether the row for that item already exists before writing.